**Q: A colleague told me the TrueGradient Planning Analysis plugin isn't only about forecasts and can also say when we'll run out of stock and how much to reorder. Is that true?**

Your colleague has it right. The TrueGradient Planning Analysis plugin for Claude includes a skill called `truegradient-supply-inventory`, which answers supply and inventory questions from TrueGradient inventory-optimization data. Stockout timing is on its list of topics, along with reorder plans, reorder points and reorder quantities.

According to the plugin's marketplace listing, the skill also covers stock on hand, total inventory, days of cover, safety stock and excess. Like the rest of the plugin, it is described as drawing on final, approved TrueGradient data only.